**Q: I have a file's ID from the Files API. Which call actually gets me the file's contents?**

Use the Download File endpoint, which is part of the beta Files API in the Claude API. It is a GET request to `/v1/files/{file_id}/content`. Put your file's ID in place of `{file_id}` and keep the `/content` segment at the end, since that segment is part of the download path. Against the Claude API host, the full call looks like this:

```bash
curl https://api.anthropic.com/v1/files/$FILE_ID/content \
    -H 'anthropic-version: 2026-10-21' \
    -H "Authorization: Bearer $ANTHROPIC_API_KEY"
```

Here `$FILE_ID` holds the ID of the File, and `$ANTHROPIC_API_KEY` holds your key, which is sent as a bearer token.